**Does Claude Code stay logged in after an admin signs a member out through the API?**

No. Sign Out User, a beta endpoint of the Claude API, ends the OAuth tokens issued to the member for this organization, so apps such as Claude Code must sign in again:

```
POST /v1/organizations/users/{user_id}/sign_out
```

Note the difference in scope between the effects. The OAuth tokens that end are the ones issued to the member for the organization making the call. Sign-in sessions and trusted devices, by contrast, are ended or removed wherever the member uses Claude, including other organizations and individual plans. The member stays in the organization throughout.